# Decision Guide: Which Claude Code Workflow Fits the Job

## When the question is how to organize the work

| Your need | Claude Code workflow |
|---|---|
| The task will take more than one sitting | Resume a previous conversation |
| Concurrent edits must not collide | Run parallel sessions with worktrees |
| You want to review the approach before Claude starts | Plan before editing |
| Your main context should stay clean | Delegate research to subagents |
| The job belongs in CI or batch processing | Pipe Claude into scripts |
| You have an everyday coding task | Use a prompt recipe, a pattern of requests for that task |

## When the question is which recipe to use

**You hit an error.** The bug-fixing recipe has three steps. Report the error ("I'm seeing an error when I run npm test"), ask for options ("suggest a few ways to fix the @ts-ignore in user.ts"), and apply one ("update user.ts to add the null check you suggested").

**Old code needs modern patterns.** Refactoring takes four steps. Identify legacy code with "find deprecated API usage in our codebase", then get advice with "suggest how to refactor utils.js to use modern JavaScript features". Apply the change safely with "refactor utils.js to use ES2024 features while maintaining the same behavior", and check it with "run tests for the refactored code".

**Some code has no tests.** This recipe also has four steps. Find the gaps ("find functions in NotificationsService.swift that are not covered by tests") and generate scaffolding ("add tests for the notification service"). Add meaningful cases next ("add test cases for edge conditions in the notification service"), and finish by running and verifying them ("run the new tests and fix any failures").